Halfway through a batch of holiday graphics, a toy-store owner sees generation stall because too many requests were sent. The canva-creator skill in Anthropic's small-business plugin defines a back-off pattern for this Canva error, `RATE_LIMIT_EXCEEDED`.

The first hit in a session is treated as a transient spike. Claude waits 60 seconds and retries that one candidate, meaning the single design option that failed.

A second hit in the same session, or any `quota_exceeded` or daily-cap error, is handled differently. Claude stops generating, does not retry, and reports progress to the owner. It then asks which of three paths to take: drop to 1 candidate per remaining row, pause and resume in 60 minutes, or stop and move on to captions with what is already generated.